A nonprofit's communications coordinator has been told to "run something on Facebook and Instagram" for the spring fundraiser. Her board wants awareness, her director wants donations, and she doesn't know how to turn those wishes into one plan.

She can use `meta-ads-campaign-planning`, a skill in the Meta Ads Skills - Automations.app plugin from the Claude marketplace. It plans a Meta Ads Manager campaign across Facebook and Instagram and aligns that campaign to three things: one objective, a conversion location, and a measurable business outcome. For her fundraiser, that means settling on a single objective instead of two competing ones, deciding where the desired action should happen, and naming a result the organization can count, such as donations. Automations.app makes the plugin, which she installs with "Add to Claude" on its listing.